**The minimal `browser_toolset_20260801` declaration**

`browser_toolset_20260801` declares the Claude API's browser use tool as a client toolset, a set of Anthropic-defined tools whose calls your application runs. The entry in `tools` can be this short:

```json
{ "type": "browser_toolset_20260801" }
```

Client toolsets don't support `name`, `strict: true`, `input_examples`, `defer_loading` on the entry itself, or a code execution caller in `allowed_callers`. The request also can't include the `fine-grained-tool-streaming-2025-05-14` beta header. Any of these leads to `invalid_request_error`.